QuickDesign's avatar reference, from the quickdesign plugin in anthropics/claude-plugins-community, adds a check before Claude writes a compose-style prompt, the kind that has the image model build a new frame. If the reason is that a change to the avatar image feels too big to edit, Claude should ask whether a fresh frame is really needed, or whether the change could be broken into smaller edits spread across the video's segments.